**How do I check that Asana is really connected?**

*Just clicked Connect on the Asana connector in Claude Tag. Is there a quick test short of filing a dummy task?*

Ask Claude directly. Go to a channel where the Asana connector is on, start a new thread, and send:

```text
@Claude what can you access from this channel?
```

Claude replies with a list of what it can reach, and Asana shows up in that list once the connector is live. Use a fresh thread for the test, because new Claude Tag threads pick up a connector automatically, whereas in an existing thread you have to ask Claude to use the service by name.